An infrastructure engineer at a legal services company already manages the keys for her databases in-house. She wants the same arrangement for whatever Claude data Anthropic stores, and her manager hopes this will also mean nobody at Anthropic can ever review the content.

Customer-managed encryption meets the first goal. It is available to qualifying customers and places the encryption keys for the retention store, where Anthropic holds retained Claude data, in the customer's own key management system (KMS). She should first check whether her company qualifies.

Her manager's hope goes too far. Customer-managed encryption controls key custody only. It does not control Anthropic's narrow safety review, in which content flagged by automated systems for potential serious harm is examined by a small, designated set of safeguards personnel under contractual confidentiality.